The data catalog, the backtester, and the coding conventions are the three subjects of the standing brief used when quant researchers explore and backtest signals in their firm's data and tools. The brief accompanies Claude Code as it runs within the research codebase, according to "The AI Investment Firm", a guide from Anthropic that covers front-office quantitative research.